TLS 1.3 was Anthropic's recommended fix on December 18, 2026, for a client or proxy that uses TLS 1.2 without P-384. TLS is the Transport Layer Security protocol. The certificates for the Claude API, Claude Console, and claude.ai were changing to P-384 keys, so such a client had to act. Enabling P-384 was the other accepted option. Anthropic also stated that the Claude API will require TLS 1.3 in the future.